# How to find and use what you already added after Claude's move to the Plugins page

When the unified Plugins page reaches your Claude account, nothing needs reinstalling. Connectors, skills, and plugins that you added earlier stay installed and keep working, and most users have no action to take. These steps apply on the web and in the Claude Desktop app once your plan has the page: Free, Pro, Max, and Ultra plans have it already, Team plans begin a gradual rollout on November 30, 2026, and Enterprise plans follow in later weeks.

## Locate your items

1. Click "Plugins" in the sidebar, or go to claude.ai/plugins.
2. Open Your plugins > Show all. Your plugins is the section shown above the plugins you can browse, and it covers plugins from your organization as well as plugins shared with you.
3. Apply the quick filters to show plugins that contain only skills or only connectors.

## Use a skill

Skills work as plugins in this experience. In a chat, click the "+" button or type "/" to use one. Sharing skills remains possible.

## Remove a plugin completely

Some plugins package skills together with a connector. Removing such a plugin leaves its connector connected, so a full cleanup takes two actions: remove the plugin, then disconnect the connector separately.

## One exception for organizations

On Team and Enterprise plans, an organization that has Skills disabled loses plugins in Claude Desktop starting November 30, 2026. An owner of the organization can prevent that by turning Skills on.